**Claude and messy feedback data**

The Claude app handles messy data when it analyzes user feedback. Mixed formats, incomplete fields, typos and handwritten notes that someone has transcribed can all be uploaded as they are. Formatting the feedback into perfect columns beforehand is not needed. A team preparing an analysis does better to put its energy into collecting comprehensive feedback than into cleaning it.